When a workspace needs to join the workspace list of a telemetry destination in the Claude API, the request is a `POST` that names both the destination and the workspace in the URL. The destination's ID fills `{destination_id}`, and the workspace's ID fills the final `{workspace_id}` segment:

```
POST /v1/organizations/telemetry_destinations/{destination_id}/workspaces/{workspace_id}
```

One workspace is added per request. The endpoint that does this is Add a Telemetry Destination Workspace.